The Message Batches API gives Claude Sonnet 5 a higher output ceiling and a lower price than the synchronous Messages API. Synchronous requests stop at 128K output tokens. Batch requests that carry the beta header below can produce up to 300k:

```
output-300k-2026-03-24
```

The larger limit is a beta capability and depends on that header. Separately, the Batch API applies a 50% discount to the model's input and output prices.